**Q: My TypeScript workers don't share a disk. How do I wire up S3 so one machine can continue a Claude Agent SDK session that another started?**

Copy the reference adapter from `examples/session-stores/s3` in `anthropics/claude-agent-sdk-typescript`, since it isn't a published package. Construct it with a bucket your AWS account owns, a prefix, and an `S3Client`, then pass it as `sessionStore`:

```typescript
import { query } from "@anthropic-ai/claude-agent-sdk";
import { S3Client } from "@aws-sdk/client-s3";
import { S3SessionStore } from "./S3SessionStore";

const bucket = process.env.TRANSCRIPT_BUCKET;
if (!bucket) throw new Error("Set TRANSCRIPT_BUCKET");

const store = new S3SessionStore({
  bucket,
  prefix: "transcripts",
  client: new S3Client({ region: "us-east-1" }),
});

for await (const message of query({
  prompt: "Hello!",
  options: { sessionStore: store },
})) {
  // ...
}

// Later, possibly on another host:
for await (const message of query({
  prompt: "Continue where we left off",
  options: { sessionStore: store, resume: "previous-session-id" },
})) {
  // ...
}
```

Replace `previous-session-id` with the first run's session ID, and resume from a working directory that matches the original run's.